**Finding the output of a built-in tool call in an Amazon Bedrock session**

A client that collects built-in tool results from a Managed Agents session on Amazon Bedrock (beta) can miss some if it checks for a single event type. When session events are listed, such a result may show up under one of two `type` values. One is `agent.tool_result` and the other is `user.tool_result`. Write the event-handling code so that it accepts a built-in tool's result from both of them.